Adding an instruction such as "Also check the Dockerfile." to a message that returns tool output does not give Claude a new token allowance. Neither does returning the tool output alone:

```json
{
  "role": "user",
  "content": [
    { "type": "tool_result", "tool_use_id": "toolu_01", "content": "<npm audit output>" }
  ]
}
```

With task budgets, a beta Claude API feature, any user message containing `tool_result` blocks continues the agentic turn in progress along with its budget, whether or not a `text` block sits beside them.